Making a Claude app cheaper or faster without losing quality is one reason to build an eval with `/claude-api build-eval`. With the eval finished, the next step depends on what should go down. If the target is response time, the workflow to run is `/claude-api latency-optimize`. For a reduction in spending, the claude-api skill provides `/claude-api cost-optimize`.